**Q: Can a Claude for Manufacturing skill call any Infor M3 transaction it finds in the session?**

No. The plugin's shared file `shared/erp-connectors.md` contains a record-by-record table and sets this limit on it: "The only M3 calls a skill may make are the ones in this table."

Each row names something the plugin reads, the matching Oracle NetSuite record, the Infor M3 call, and the M3 fields used. The purchase order row, for example, pairs NetSuite's `purchaseorder` with `PPS200MI_SearchHead` and `PPS200MI_LstLine`. Other rows cover the part master, items at a warehouse, on-hand stock, work orders, operations, work order materials, sales orders, shipped lines, receipts, suppliers, usage and open demand, and the server clock.